**Linux, macOS and Windows compared: how `test-e2e` is firewalled**

In the anthropics/claude-agent-sdk-python repository, a GitHub Actions job that calls Claude normally has `runs-on: ubuntu-24.04-firewall`. This GitHub-hosted runner filters the job's outbound network traffic, and the repository's CLAUDE.md says such jobs must not be moved to a different runner. The `test-e2e` job in `test.yml` is a listed exception, since it runs on three operating systems and GitHub offers no such runner for macOS or Windows.

| | Linux | macOS | Windows |
|---|---|---|---|
| Mechanism | `ubuntu-24.04-firewall` runner | `.github/scripts/run-e2e-firewalled-macos.sh` | `.github/scripts/run-e2e-firewalled-windows.ps1` |
| What limits outbound traffic | The runner's filter | The OS firewall | The OS firewall |
| Looked at by the hardening check | Yes | No | No |

On macOS and Windows the scripts run the tests as a separate non-administrator user, and the OS firewall limits that user's outbound traffic to the Claude API. CLAUDE.md says to keep running the tests this way.

The repository's workflow hardening check confirms that the matrix's only Linux entry is `ubuntu-24.04-firewall`. It does not look at the macOS and Windows steps, so the two scripts have to be kept by hand.

The exception is recorded, with its reason, in an exemption table in `.github/scripts/check_workflow_hardening.py`. Any other job that cannot meet the firewall-runner or auto-permission-mode protection is added to the matching table in the same way. A job listed in `EXEMPT_FROM_AUTO_MODE` must set no permission mode at all, and the check itself is not to be skipped or weakened.